**Q: I've always set `temperature` on my Claude calls. After switching to API version `2026-10-21`, I get a 400. Which value is allowed now?**

None is. In Claude API version `2026-10-21`, the three sampling parameters `temperature`, `top_p` and `top_k` are not accepted, and sending any of them returns a 400 error. The rule covers all models, so picking a different model or a different value won't help, and neither will changing the `thinking` setting.

Remove all three fields from your requests when you use this version. The earlier version `2023-06-01` accepts some sampling values, with ranges that depend on the model, which is why older code that set `temperature` may have worked before the switch.